**How many tasks are accepted, and how many run together**

Two questions arise when a main agent hands out parallel work: how long may the list be, and how much of it may execute simultaneously? Anthropic's orchestration mode example for the Claude API answers them separately, which lets the model plan a big backlog that is not launched in one burst. The list length for a single fan-out is bounded by `MAX_TOTAL_SUBTASKS`. Simultaneous execution is bounded by `MAX_CONCURRENT`, which the Python code sets with `MAX_CONCURRENT = 10`. One exception applies: in the PHP port, subagents execute one after another, so the concurrency constant has no effect there.